Not every tool-related adjustment to a Claude API request wipes the whole prompt cache. Rewriting the definitions of the tools (their names, descriptions or parameters) invalidates cached tools, cached system prompt and cached messages alike. A milder case keeps both the tool definitions and the system prompt cached and costs the request only its cached message blocks. That milder case is a change to the `tool_choice` parameter.